Priya maintains a chat backend that calls the Claude API in two ways. Some requests wait for the whole reply, and others show text as it arrives. Her error dashboard groups failures by HTTP status code, but the incremental requests sometimes report a named event that fits none of her groups.

The event is `overloaded_error`, sent inside a Claude API stream. A reference answer in the evaluation set of the Claude Cookbook's retrieval augmented generation guide, published July 2, 2024, gave the mapping: an `overloaded_error` event in a stream would normally correspond to HTTP status code 529 in a non-streaming context.

Priya therefore files both signals under one heading. When her stream handler sees `overloaded_error`, it counts the failure alongside the 529 responses from her non-streaming calls, and the dashboard shows overload as one category.